**Q: I'm building on the Model Context Protocol and want my client and server to signal support for something that isn't in the core spec. Is there an official place for that?**

Yes. The 2026-07-28 revision of the Model Context Protocol (MCP) specification added an `extensions` field to both `ClientCapabilities` and `ServerCapabilities`, the structures in which a client and a server each declare what they support. The field exists to support optional extensions, meaning functionality beyond the core protocol. Since it was added on both sides, clients and servers can each declare extensions. One official example from the same revision is tasks, which moved out of the core protocol into the `io.modelcontextprotocol/tasks` extension.